**Q: Last month we opened an internal plugin to one pilot group on Claude Enterprise. The pilot's over. How do I see what's set and undo it through the API?**

Use the installation settings resource of the Plugins API, which governs who can use an organization-owned plugin.

```
GET    /v1/organizations/plugins/{plugin_id}/installation_settings
POST   /v1/organizations/plugins/{plugin_id}/installation_settings/{target}
DELETE /v1/organizations/plugins/{plugin_id}/installation_settings/{target}
```

Start with the `GET` to read the current settings. The `{target}` segment says what a setting applies to: the whole organization or one group. `DELETE` removes either kind, so it clears the pilot group's setting. If the pilot succeeded and you want an organization-wide setting, `POST` sets it. On your Enterprise Admin API key, `read:plugins` covers the `GET` and `write:plugins` covers the other two.